**In what order does the Claude Cookbook RAG guide cover things? I assumed evaluation comes at the very end.**

Evaluation comes earlier than you expect. The Claude Cookbook guide on Retrieval Augmented Generation (RAG), published July 2, 2024, builds its evaluation system right after the first level, before either of the improved pipelines. The order is:

1. Setup
2. Level 1 - Basic RAG
3. Building an Evaluation System
4. Level 2 - Summary Indexing
5. Level 3 - Summary Indexing and Re-Ranking

There are three levels in total. Level 2 introduces summary indexing, and Level 3 keeps summary indexing while adding re-ranking with Claude. The guide reports its performance gains against the basic pipeline from Level 1.